Video at 720p or 1080p, a gallery view of 25 videos and virtual backgrounds have one prerequisite in common when a Zoom meeting is embedded in a web application with the Zoom Meeting SDK for Web: all three need SharedArrayBuffer. The claim comes from zoom-meeting-sdk-web, a skill of the partner-built Zoom plugin in the anthropics/knowledge-work-plugins repository, which groups them as HD features. Among common failure points, that skill also names "missing SharedArrayBuffer headers when higher-end meeting features are expected".